A QA tester named Tomás is used to chat tools in which commands begin with a slash. He commented `/claude fix the failing date test` on a merge request, and nothing happened, although his teammates get answers from the assistant every day.

The team's assistant is Claude Code for GitLab CI/CD, a beta integration maintained by GitLab that runs Claude Code in pipeline jobs. It responds to a mention, so the comment must contain `@claude`, not `/claude`. Tomás should post it again in this form:

```text
@claude fix the failing date test
```

The spelling is one of two conditions. The project's mention trigger, the setup that starts the job when a comment mentions `@claude`, must also be configured. If a correctly written mention is still ignored, that trigger is what he should ask a maintainer to check.